H1 alignment, 301 migrations, cannibalization and branded splits are among the search engine optimization jobs that one Claude marketplace plugin says it covers for AI agents. Its listing also names audits of CTR (click-through rate) bleed, striking-distance wins and settled-window comparisons. All seven appear in the description of SEO Skills, the plugin by Surendran B on claude.com.